"If I fix this AI-written email for Dana today, will I have to fix it again next quarter?" asks an account executive. He also wants to know whether he can tweak messages for the several hundred people matched by a filter. The contact-actions skill in the Common Room plugin answers both questions.

An edit to a message from RoomieAI, Common Room's AI message writer, is saved on the contact, and later enrollments reuse it, so his fix for Dana carries forward. A run built from a filter is different: it can't carry edits. Any contact without a saved edit gets a message that RoomieAI writes at send time. The skill instructs Claude to tell the seller this plainly, so he knows which messages were reviewed and which will be generated when they are sent.